Omar owns a dry-cleaning shop. None of his tools are linked to Claude, and when asked for a few figures he replies that he'd rather not type numbers. He can download a spreadsheet file, though.

The business-pulse skill, the one-page snapshot in Anthropic's small-business plugin, covers this case. When no connectors are available and the owner doesn't want to type figures, it tells Claude to point to two sibling skills that run off a file export:

- `cash-flow-snapshot`
- `report-builder`

Both take a CSV. The suggestion comes with a caveat that Claude is told to state plainly: this route gives a partial picture, not the full one. Omar can hand over his export to either skill, knowing the limit in advance.